A freelance consultant builds decks for several clients, each with its own slide design, and wants a short list of checks that applies to all of them. The Pitch Agent plugin's pitch-deck skill, in Anthropic's anthropics/financial-services GitHub repository, lets colors, fonts, spacing and layout follow the template, yet its formatting standards name five principles that remain constant regardless of template.

Text must be readable against its background. Tables must be actual table objects; the standards warn that text with tab spacing will never align properly and looks unprofessional. Content should fill the available space appropriately. Formatting should be consistent across parallel elements. Charts and images should be properly sized. The consultant can run these five checks on every client's deck, while taking brand colors and font family from whichever template is in use.